**In what order should a hand-written Go loop for Claude check stop reasons? I was planning to test for tool calls first.**

Test for a pause first. Anthropic's example manual tool loop for the Claude Go SDK checks `anthropic.StopReasonPauseTurn` ahead of any other stop reason. That value, `pause_turn`, means a server-side tool (one the API runs itself, such as web search or code execution) reached its iteration limit. The loop responds with `continue`, which re-sends the request so the turn can carry on:

```go
if resp.StopReason == anthropic.StopReasonPauseTurn {
    pauses++
    if pauses > 5 {
        log.Fatal("turn still paused after 5 resumes")
    }
    continue
}
```

None of your own tools run on that pass, and no tool-result message is added. The `tool_use` check comes only after this block.